**Q: Standing up our whole service locally is a half-day job, and honestly I only care how long one particular kind of Claude API call takes. Does the claude-api skill have anything lighter?**

It does. The skill ships a script called the probe, at `shared/latency-optimization/latency_probe.py`, which times one request shape while your application stays switched off. It accompanies the `/claude-api latency-optimize` workflow, whose rules still apply. Nothing billed runs until you say yes. Time the current setup beside the change within one run and from the same client, because latency shifts with traffic load and time of day. A shorter wait alone does not make a win either: without an eval, timings are labeled "quality not checked".